**Getting a Python client ready for graph extraction**

Before any text can be sent to Claude for entity extraction, the environment needs its packages and a client object. One pip command covers the dependencies, `load_dotenv()` from `python-dotenv` runs next, and `anthropic.Anthropic()` produces the client used for later calls:

```python
%pip install anthropic requests networkx matplotlib python-dotenv pydantic

import anthropic
from dotenv import load_dotenv

load_dotenv()
client = anthropic.Anthropic()
```

These are the opening steps of the Claude Cookbook guide titled "Knowledge graph construction with Claude".